The 4D Framework is the foundation of AI Fluency, the ability to use AI efficiently, effectively, ethically and safely. It consists of four competencies: Delegation, Description, Discernment and Diligence. The Claude Academy course "AI Fluency for small businesses" places these four at the heart of effective AI collaboration, introducing the framework in its first lesson and teaching it in the lesson that follows.